The `/pdf-viewer:sign` command in Anthropic's PDF Viewer plugin places a signature by calling the `interact` tool with the `add_annotations` action and an annotation whose type is `image`. Its example puts the file `/path/to/signature.png` on page 3 with a width of 150:

```json
{"action": "add_annotations", "annotations": [
  {"id": "sig1", "type": "image", "page": 3,
   "imageUrl": "/path/to/signature.png",
   "x": 400, "y": 700, "width": 150}
]}
```

Width and height are auto-detected from the image if they are omitted.